A two-person studio runs a language-tutoring app on the Claude API and can afford only part of its speed experiments. With money for the final confirming re-run already held back, they need to know what to run first.

A measured latency search spends what remains in a fixed order and stops where it runs out:

1. The single-request, log and count routes, caching first.
2. The quick first pass over model configurations, each a mix of model, effort and thinking.
3. The first full pass over the eval for configurations still in.
4. Their later passes.
5. Changes measured alone on the eval, ordered by expected saving.
6. Combinations, meaning sets of changes switched on together.

If the studio's money ends during step 4, steps 5 and 6 go unrun.